**Where EFS gets switched on for a Bedrock end customer**

*I've spent an hour hunting for a workspace toggle for Enterprise Frontier Safeguards. We serve customers via Amazon Bedrock. What am I missing?*

The workspace wording comes from Claude Platform. On Amazon Bedrock, the end customer's project fills the role of a workspace with Enterprise Frontier Safeguards (EFS) on. Each end customer who uses EFS is isolated in their own Bedrock project in your AWS account, linked to the user profile that identifies them to Anthropic. EFS is on for the project and off for the account. You enroll a project like this:

```bash
aws bedrock put-trusted-access-program-project-enrollment \
  --program-identifier anthropic-efs \
  --project-identifier "$PROJECT_ID" \
  --opt-in enabled \
  --region us-east-1
```